**Q: I have one subagent working on the API and another on the web package, each in its own worktree. Can each get a different sparse checkout?**

No. In Claude Code, every worktree in a session uses the same `worktree.sparsePaths` list. If one subagent needs `packages/api/` and another needs `packages/web/`, put both in the list:

```json
{
  "worktree": {
    "sparsePaths": [
      ".claude",
      "packages/api",
      "packages/web"
    ]
  }
}
```

The setting is still especially worthwhile for subagent worktree isolation. Subagents are parallel Claude instances spawned to handle subtasks, and each one running in a worktree receives a lightweight checkout of the listed directories and root-level files instead of the full repository tree.